**`slack_workspace` under `sources.model` and `sources.reply_mode`**

`sources.model.slack_workspace` and `sources.reply_mode.slack_workspace` are members of the `anthropic_beta_claude_tag_slack_workspace` data source in the Anthropic Terraform provider, currently in public beta. The enclosing `sources` attribute gives, setting by setting, the settings level that a value comes from, and `slack_workspace` stands for the workspace level. Both members contain a read-only String, `slack_workspace_id`, which is the workspace's identifier and starts with `slws_`.

```
sources.model.slack_workspace.slack_workspace_id        # String, read-only, starts with slws_
sources.reply_mode.slack_workspace.slack_workspace_id   # String, read-only, starts with slws_
```